One rule in a car rental company's list of sites for Claude shows an expression string that the others lack, and a Java developer wants his provisioning tool to copy it onto new rules. The Claude Tag API, in beta and only for Claude Enterprise organizations, doesn't support that.

The string is `match.condition` on a domain entry, which is a Bundle's allow or block rule. It is an additional condition on the request, written in Common Expression Language (CEL). Responses include it, but the API can't set it, so his tool can only read and display the value.

When an entry has no condition, the field is `null`. His Java code sees `Optional.empty()`. Other SDK languages differ: Python and Rust give `None`, Ruby gives `nil`, and Go gives the empty string `""` in `Match.Condition`.